A language school's developer, Amara, wants her software to take in the spoken words of a Zoom lesson while the lesson is still running, so that a study tool can work with them as they arrive.

This is live stream ingestion, and the partner-built Zoom plugin for Claude in Anthropic's knowledge-work-plugins repository has a dedicated route for it. The plugin's Query Routing Playbook, a reference file of the `zoom-general` skill, sends queries about live audio, video or transcript stream ingestion to `zoom-rtms`. The reason it gives is "Real-time media and transcript pipeline".

In the playbook's sequencing, `zoom-rtms` belongs to the event/media skills, together with `zoom-webhooks` and `zoom-websockets`. These are added in step four, based on requirements, after `zoom-general`, after `zoom-oauth` where protected resource access is required, and after one primary runtime/API skill.